The Claude Financial Data Analyst quickstart has a frontend built on Next.js 14 and React. TailwindCSS and Shadcn/ui components are also part of that frontend stack. Two further libraries have specific jobs in the app: Recharts handles data visualization, and PDF.js handles PDF processing. The project is one of the quickstarts that Anthropic publishes in its claude-quickstarts GitHub repository.